**A job too large for one context window**

What should a developer on Claude Platform do when a piece of work is bigger than a single context window can hold? The recommended move is to break it into parts and pass those parts to lower-cost Claude models. This arrangement, which uses more than one model, is called the orchestrator strategy, and work exceeding a context window is the condition it is meant for.